A researcher has just received his HackerOne invite for Anthropic's jailbreak testing and is about to sign up for a Claude Console account with the personal address he uses for everything. He should stop and change the email field. Participants in Anthropic's Model Safety Bug Bounty Program, which seeks universal biological jailbreaks of the Constitutional Classifiers system, must use their `@wearehackerone.com` email alias to create a Claude Console account. This is a requirement, so neither his personal address nor his employer's address meets it. The Program is run through HackerOne, and anyone who does not already have a HackerOne account is asked to create one before applying so that the invite can arrive on that platform.